"Search and tools", in the lower left of the Claude enterprise search project (Team and Enterprise plans), is where a user enables or disables specific connectors. Changes made there apply to new conversations in the project. A separate control, "Connect" in the project's Instructions section, enables additional connectors after initial setup: the user clicks it and allows access to the tools and connectors shown in the modal.